A refusal can still reach an application after it has asked the Claude API to retry declined requests on other models. The second model may say no under safeguards of its own. Or, when the request uses `fallbacks: "default"`, there may be no recommended model for that refusal category, so the refusal stands even for a category that isn't excluded. Applications using server-side fallback therefore still need refusal handling.